Rosa, who administers Claude for a design agency's web team, plans a cautious rollout in which Claude works on GitHub pull requests for just a few named people. She chose that restriction but hasn't entered anyone yet. The **Claude Ship** page (https://claude.ai/admin-settings/claude-ship) now shows:

**PR Steward isn’t available for your organization.**

PR Steward is the Claude feature that watches GitHub pull requests, and this setup message gives Rosa two things to check. The first is the set of requirements for PR Steward. The second is the **Runs for** setting: if it is **Listed users only**, she needs to add a username.

Rosa's **Runs for** setting is **Listed users only** with an empty list, so she adds the username of the first developer in her trial group. She checks the requirements as well.